The server-wide settings `web_tools.allowed_domains`, `web_tools.blocked_domains` and `web_tools.max_content_tokens` affect which agents a self-hosted Claude Managed Agents server will save. An agent that conflicts with these limits is refused, for example one that lists a domain you don't allow. When an agent that already exists conflicts with them, update it before you start sessions with it.